Until maturity stages were introduced by SEP-3392 (created 2026-09-25), a Model Context Protocol (MCP) extension was either experimental or official, with no concept of how mature it was. The repository prefix marked the difference: `experimental-ext-` meant no promise of stability, while `ext-` meant the extension had graduated by way of an Extensions Track SEP. That two-kind model was the one laid down in SEP-2133.